An insurance-claims triage service in Python sends ordinary messages to Claude and also runs agent sessions through the SDK's beta `client.beta.sessions.*` methods. Management now wants usage billed through AWS, and the developer has begun sketching a translation layer that would map every existing call to an AWS equivalent.

With Claude Platform on AWS, which Anthropic operates, no such layer is needed. Only the line that builds the client changes. After `pip install -U "anthropic[aws]"`:

```python
from anthropic import AnthropicAWS

client = AnthropicAWS()  # was Anthropic()
```

From there the object is used exactly as `Anthropic()` was: `client.messages.create(...)`, `client.beta.sessions.*` and the rest stay as written, and model IDs remain bare, such as `claude-opus-5-6`. The environment must supply `AWS_REGION` and `ANTHROPIC_AWS_WORKSPACE_ID`.

Some per-feature exceptions exist. One affects Managed Agents sessions: a session can run without user events for at most 6 hours before it needs reauthentication, and sending any user-role event continues it.